# Decision guide: three questions when running agents under OpenShell 0.1.2

The answers below follow the findings of the openshell-policy project in Anthropic's claude-quickstarts repository, which proves each NVIDIA OpenShell sandbox's network policy against a signed ceiling that OpenShell calls a boundary policy.

**Should a rule list a shell?** Only if everything the shell starts may reach the endpoint. The project tested 0.1.2 (Linux x86-64, Docker Engine 29.9, `require_binary_identity:true`) with a rule permitting only `/usr/bin/bash`. Bash's own `/dev/tcp` connection was allowed, and so was curl as bash's child (`bash -c 'curl …; true'`) or grandchild. Curl was denied when run directly, when run as `sh -c 'curl …; true'`, and when it replaced bash through `bash -c 'curl …'` or `bash -c 'exec curl …'`. The project says containment proofs stay valid under this behavior, because the two policies in a proof are interpreted alike. It matters only for how rules are written.

**Where should an agent look for the reason behind a denial?** On 0.1.2 with the docker driver, a denied connection was simply refused. The project's ISSUES.md asked OpenShell's maintainers either to return the documented structured answer, an HTTP error with a JSON body, or to document that in the docker driver's transparent mode the reason comes only from `policy.local`, at `/v1/denials`.

**Where should the gateway and tools run on Docker Desktop for macOS?** On the Linux VM's host network. The project's `stack/openshell/docker-compose.yml` gives the gateway host networking:

```yaml
network_mode: host
```

The Mac cannot reach a gateway placed there, so the OpenShell CLI, the prover and the project's agentpolicy tool run in an ops container beside it, through `scripts/ops`.